**Retrying a declined Claude payment**

Retrying the payment is one of the steps Anthropic suggests after a card is declined on a Claude purchase. It takes two forms. A customer with access to another payment method can consider using it to complete the purchase. Attempting the transaction again at a later time may also be worthwhile, because temporary technical issues or network disruptions can sometimes cause declines and may resolve on their own.